An old script that writes product descriptions for a furniture shop crashes on its first line after the `anthropic` Python SDK is bumped from 0.x to 1.x. The line is `from anthropic import AI_PROMPT, HUMAN_PROMPT`, and further down the script sends one long prompt string to `client.completions.create()`.

This is Text Completions, the older prompt-string interface at `/v1/complete`, and SDK 1.x removes it. `client.completions.create()`, the `Completion` types and the constants `anthropic.HUMAN_PROMPT` and `anthropic.AI_PROMPT` are all gone. Switching to the `AnthropicBedrock` client is no way around it, since the removal applies there too. Each call has to be ported to the Messages API through `client.messages.create()`, which takes a list of role-tagged messages. Among the 0.x to 1.x changes, this is the one that is not mechanical, so the developer works through each call individually.